Agentic workflows are one use of strict tool use, and the Claude API feature fits three other needs too. It applies when tool parameters have to be validated, when function calls have to be type-safe, and when a tool is complex, with nested properties in its schema. In each case the developer sets `strict: true` on the tool definition, and Claude's inputs follow the tool's JSON Schema when the stop reason is `tool_use`.